Claude Mythos 5.2 and Claude Mythos 5.1 are listed for the browser use tool on Amazon Bedrock (bedrock-runtime), while Claude Mythos 5 is not on that platform's list. The browser use tool lets Claude navigate and act on webpages, through the Messages API, in a browser that your application controls. Compared with Claude Platform on AWS and Microsoft Foundry (hosted on Azure), bedrock-runtime stands alone here: neither of those two platforms lists any Claude Mythos model for the tool.